**Effect of setting `tools` on an `mcp_toolset`**

Filling in `tools` on an `mcp_toolset`, the Messages API entry that configures one Model Context Protocol (MCP) server's tools, pins that server's list (beta, with `mcp-client-2026-09-15` or `mcp-client-2026-11-21`). Copy the value from the server's `mcp_tool_listing` block. The API then skips asking the server, the response has no listing block for it, and the toolset contains exactly those entries, with `default_config` and `configs` applied.

```json
{
  "type": "mcp_toolset",
  "mcp_server_name": "example-mcp",
  "tools": [
    {
      "name": "echo",
      "description": "Returns the text it receives.",
      "input_schema": {
        "type": "object",
        "properties": { "text": { "type": "string" } },
        "required": ["text"]
      }
    }
  ]
}
```